**A colleague showed me the instructions he saved in claude.ai yesterday, yet the Compliance API gives `null` for him. I'd been reading `null` as "has no instructions." Can I rely on that?**

You can't. The beta, Claude Enterprise-only endpoint `GET /v1/compliance/organizations/{org_uuid}/user_preferences` withholds instructions for some members, such as those who chose to start fresh in a domain claim. It treats them as having no instructions even if they save new ones later, which could explain your colleague's result.

Such members are left out by default. With `include_unset=true`, they appear with `null` for both `conversation_preferences` and `cowork_global_instructions`. Nothing in the response separates withheld from unset, so neither a missing member nor a `null` value proves that someone has no instructions.